**Questions and answers: outside rules cited in the clinical-trial-protocol template**

The clinical-trial-protocol skill in Anthropic's anthropics/healthcare repository carries a protocol template, FDA-Clinical-Protocol-Template.md, that points to standards from the International Conference on Harmonisation (ICH) and policies of the National Institutes of Health (NIH).

*Which parts of ICH Good Clinical Practice (GCP) support the handling of protocol deviations?*
The example text in section 10.1.10 calls its practices consistent with three parts. They are 4.5 Compliance with Protocol, sections 4.5.1, 4.5.2 and 4.5.3; 5.1 Quality Assurance and Quality Control, section 5.1.1; and 5.20 Noncompliance, sections 5.20.1 and 5.20.2.

*Which publication and data sharing rules are listed without a condition?*
Section 10.1.11 says the study must comply with the NIH Public Access Policy, the NIH Policy on the Dissemination of NIH-Funded Clinical Trial Information, the Food and Drug Administration Amendments Act of 2007 (FDAAA), the Clinical Trials Registration and Results Information Submission rule, and the NIH Data Sharing Policy and Implementation Guidance. It adds any other relevant policies, for instance a data sharing or publication policy specific to an NIH Institute or Center (IC).

*Which are marked "if applicable"?*
Two carry that condition: the NIH Data Sharing Policy and the NIH Genomic Data Sharing Policy.

*What does the Genomic Data Sharing Policy cover?*
According to the template's example text, it applies to all NIH-funded research that generates large-scale genomic data, human or non-human, and to the use of these data for subsequent research.

*What counts as large-scale data?*
The template names genome-wide association studies (GWAS), single nucleotide polymorphism (SNP) arrays, and genome sequence, transcriptomic, epigenomic and gene expression data.